Records of each Claude call print just fine in a surf-forecast app, so the setup looks finished. Then the developer checks the outgoing requests and finds neither a `traceparent` nor a `baggage` header.

This is a pitfall of OpenTelemetry tracing with the Anthropic TypeScript SDK. `TracerProvider` from `@opentelemetry/sdk-trace` does not register a propagator, the component that writes tracing information into request headers. The SDK relies on the propagator registered with `propagation.setGlobalPropagator(...)` to send those two headers, so it needs a registration of its own:

```typescript
import { propagation } from "@opentelemetry/api";
import {
  CompositePropagator,
  W3CBaggagePropagator,
  W3CTraceContextPropagator,
} from "@opentelemetry/core";

propagation.setGlobalPropagator(
  new CompositePropagator({
    propagators: [new W3CTraceContextPropagator(), new W3CBaggagePropagator()],
  }),
);
```

Adding this call next to `trace.setGlobalTracerProvider(provider)` in the startup code gives the SDK a propagator for `traceparent` and `baggage`.